**The same-address check for an unseen `sub`**

The same-address check in Sign in with Claude (beta) prevents duplicate accounts when an ID token's `sub` (the per-app user ID) is new. It needs the `email` scope and uses `email_verified`, which is `true` or absent.

| Account with the address | `email_verified` | Action |
|---|---|---|
| None | Either | Present your privacy policy and own terms, then create an account. |
| Found | `true` | Use it with no login. |
| Found | Absent | Require one login to it, even if the browser is already logged in. |

If the user logs in to a different account, don't link it.